Since Tuesday, the checking server at a travel agency has received file uploads from Claude users but no typed prompts and no tool calls. Its maintainer wants to know whether someone switched that half off.

The server is the organization's Inference hooks endpoint, and the Compliance API feed (`GET /v1/compliance/activities`) records configuration changes as `inference_hooks_config_updated`. The `validate_prompts` field says whether Inference hooks validate prompts and tool calls after the change. When it is off, neither is sent to the endpoint.

A missing value needs care. On a save, the field is null or absent when three things all hold: the save left the setting out, prompt validation is on, and the setting is not available to the organization. On the record written when Inference hooks was turned on, which sets `enabled` to false, it is null or absent unless prompt validation was off or file validation was on.